`_videoUpdateInterval` and `_lastPreviewVideoUpdate` drive frame throttling in the WPF video handler of the Zoom plugin's Video SDK Windows guide, part of Anthropic's knowledge-work-plugins repository. If the time since `_lastPreviewVideoUpdate` is shorter than `_videoUpdateInterval`, the handler returns early. Otherwise it records the current time in `_lastPreviewVideoUpdate` and goes on to display the frame. The throttling holds updates to about 30 fps.

```csharp
// Frame throttling (~30fps)
if (DateTime.Now - _lastPreviewVideoUpdate < _videoUpdateInterval) return;
_lastPreviewVideoUpdate = DateTime.Now;
```